**Q: My understanding is that a service account belongs to no workspace until someone adds it. So I need to add ours to the default workspace first, correct?**

That belief is mistaken for the default workspace. On Claude Platform, every service account is already an implicit `workspace_user` member of the default workspace, without anyone adding it.

The reason to add it explicitly is to choose its role. Call the Claude API's Create Service Account Workspace Member endpoint, `POST /v1/organizations/workspaces/{workspace_id}/service_accounts`, with the default workspace's ID as `workspace_id`, and the service account is assigned the role you supply:

```json
{
  "service_account_id": "svac_01SDCCSbTxrXDpWc1phhtcfK",
  "workspace_role": "workspace_developer"
}
```

This call needs an OAuth access token with the `org:admin` scope. An Admin API key is not accepted.